A read that Claude takes over from a failed subagent should obey the same system-specific instructions the subagent would have obeyed. To ensure this, the `/pre-meeting` skill in Anthropic's Claude for Financial Advisors plugin sets a step ahead of the first call: check whether the plugin has a folder named for that system, and if so read all of its files and keep to them from start to finish of the read. The step applies where such a provider file exists, and Claude finds out by listing `${CLAUDE_PLUGIN_ROOT}/providers/`.